Samuel, a data engineer, signs in to Google Cloud from his laptop with `gcloud`. He wants to save an MCP server token for his agents and is unsure what belongs in the `Authorization` header. For Google Cloud (Anthropic managed), the example that creates a vault credential in the Managed Agents beta authenticates with an access token from Google application default credentials, which `gcloud` prints inline:

```bash
curl https://claude.googleapis.com/v1/projects/$ANTHROPIC_GOOGLE_CLOUD_PROJECT/locations/global/workspaces/$ANTHROPIC_GOOGLE_CLOUD_WORKSPACE_ID/invoke/v1/vaults/$VAULT_ID/credentials \
    -H 'Content-Type: application/json' \
    -H 'anthropic-version: 2026-10-21' \
    -H 'anthropic-beta: managed-agents-2026-04-01' \
    -H "Authorization: Bearer $(gcloud auth application-default print-access-token)" \
    -d '{
          "auth": {
            "token": "bearer_exampletoken",
            "mcp_server_url": "https://example-server.modelcontextprotocol.io/sse",
            "type": "static_bearer"
          },
          "display_name": "Example credential",
          "metadata": {
            "environment": "production"
          }
        }'
```

Two tokens appear here, and they do different jobs. The Google access token in the `Authorization` header authenticates Samuel's request, taking the place that an Anthropic API key holds on the Claude API. The `token` in the body is the MCP server secret being stored.